**One project wraps up while others continue**

An agency runs a single Claude Managed Agents configuration across many client projects. Each project's context has to last through many sessions, and when one project finishes, its memory should be archived without touching the rest. The same need appears when memory is divided by team or by end user. Duplicating the agent is unnecessary. Create a separate memory store (the beta feature for text documents that persist across sessions) per project, and attach the matching one when each session is created.